Rashid works on logistics software and launches Claude Code with extra instructions tacked onto its base prompt. His list started at three lines and now runs to forty, a few of which disagree with each other.

He is using the `append-system-prompt` flag, which adds instructions to Claude's default role for one invocation. Anthropic's June 18, 2026 article "Steering Claude Code" said this method is best for adding specific coding standards, output formatting or domain-specific knowledge. It also warned of diminishing returns for adherence: generally, the more instructions provided this way, the less strictly Claude will follow them, particularly if any contradict. Rashid's fix follows from that warning. He can cut the list back to the standards, formatting and domain knowledge that matter, and remove the lines that conflict.